The Claude Cookbook recipe "Async multi-agent orchestration" is a Python skeleton with no domain task in it. It contains only the messaging mechanics between agents and the mechanics of subagents, for two patterns: a fixed N-agent team and dynamically spawned async subagents. Leaving the domain work out lets a developer see exactly which tools fire and in what order. Once the sequence is clear, the developer drops in their own tools and their own task.